Appraisals from a board game collection valuer sometimes come back unfinished, and the developer nudges them along with a new user message that says "keep going".

The Claude Messages API can pause a long-running web search turn, which it signals with `stop_reason: "pause_turn"`. To resume, send the paused assistant message back unchanged in a new request. In the Python SDK:

```python
while response.stop_reason == "pause_turn":
    messages.append({"role": "assistant", "content": response.content})
    response = client.messages.create(
        model="claude-opus-5-6",
        max_tokens=4096,
        messages=messages,
        tools=[{"type": "web_search_20250305", "name": "web_search"}],
    )
```

That loop suits requests without Resumable Messages, a beta feature. When a request enables Resumable Messages, the paused response should be continued with its resumption token, because a continuation request that enables the feature and has no token can return a 400 error.